The Claude API's memory tool (`memory_20250818`) does not shrink the context window of the session that is using it. In the Claude Cookbook context engineering tutorial (March 20, 2026), the first research session had memory enabled, read four review documents of about 27,000 tokens each, and saved its notes to `/memories`. Its context still peaked at 171,935 tokens. Controlling growth within a session is the role of compaction and tool-result clearing.